Showing its work, with provenance and conflicts included, is what Tribe AI designed one agent in its Brand Voice plugin for Claude Cowork to do while it searches platforms on its own. The README for the plugin sums up this pairing of independence and transparency in the phrase "autonomous but accountable." The component it applies to is the discovery agent, `discover-brand.md`.